**Triage in sequence: what Claude Tag does after a CI incident opens at Anthropic**

This sequence reflects the process that Continuous Integration (CI) engineer Sachin Malhotra described on August 18, 2026, for his team's on-call agent, which runs on Claude Tag in Slack.

**At the start.** Every new investigation begins by reading `lessons.md`, the running markdown log of incidents the team has resolved. Claude's first hypothesis therefore starts from what has happened recently.

**The work fans out.** Claude Tag kicks off a dynamic workflow in which an orchestration agent spins up executor subagents to investigate each dependency and source of truth. For this team those are Grafana, the log store, PagerDuty, GitHub, Kubernetes and Slack incident channels, all wired up via MCP Connectors. Several leads are chased in parallel, which helps reduce MTTR (mean time to resolution).

**Throughout.** An investigation skill guides both the orchestrator and the executors, with more detailed reference markdown files for each bug class. One example is a 617-line skill for shadow divergence bugs that encodes every step Malhotra takes in a typical investigation.

**Findings return.** Executors report to the orchestration agent, which synthesizes the information into a SITREP, or situation report.

**Within 4 minutes, in the fastest cases.** Malhotra reported that the first report names the root cause this quickly at best.

**At 14 minutes, the median.** This is his figure for the time from an incident opening to Claude's first evidence-grounded analysis.

**In the log.** Claude appends to `lessons.md` automatically. The log records, for each resolved incident, what happened, the root cause, the fix and the gotcha worth remembering.